**Q: Our interest group has a rough idea for an MCP add-on. Don't we need an accepted proposal before we can prototype it in a repository?**

No. Experimental extensions in the Model Context Protocol are an incubation pathway made for Working Groups and Interest Groups, and you can prototype there before a SEP (the formal proposal filed in the main MCP repository) or alongside one.

You have two places to put the work. It can go under `specification/experimental/` inside an existing `ext-` repository, or it can get a repository of its own with the `experimental-ext-` prefix, such as `experimental-ext-interceptors`. If you choose the second option, the entire contents of that repository count as Experimental, which means the design may change or disappear.